Handling partial responses and using timeouts are two best practices for Claude API streaming in the Python SDK. A partial response is the incomplete content that an application may hold after a stream is interrupted, and streaming code needs a path for that case. Timeouts have no single prescribed value in this guidance; each application sets what is appropriate for it. A story generator, for instance, should not assume that the paragraphs printed before an interruption make up the whole story.